**Worked example: a Pro user signs up while adding a connector**

Maya has a Claude Pro plan and uses claude.ai. She has no account with Example, a product whose remote MCP connector has a Verified listing and offers Claude as a sign-in option, a feature that is in beta.

During a chat, Claude suggests the Example connector and Maya adds it. A connector suggestion in a chat is one of several starting points for this flow. She could also have started from Example's listing in the Connectors Directory, from a suggestion in Cowork or on the **Code** tab, or from a plugin that includes the listing's server address.

A dialog box asks **How do you want to sign in?** and gives two choices. **Continue with Claude** signs her up, or signs her back in, with her Claude account. **Use a different login** opens Example's usual login page. Maya picks **Continue with Claude** and, as a new user, sees three pages in this order:

1. Claude's approval page, which displays the name of Example's OAuth app and the details that the app asks for.
2. Example's sign-up steps, including its privacy policy and terms.
3. Example's permission screen, where she allows Claude to access her Example account.

After the third page, Maya returns to Claude with the connector connected.

Suppose she had closed the browser partway through sign-up. On the Free, Pro, Max, and Ultra plans, the dialog box appears when the person adds the connector and appears again when they retry an unfinished first sign-in, so Maya would be offered both choices a second time.